Some clusters let the Claude apps gateway pod reach the identity provider (IdP) through a forward proxy and no other way, which can end boot with an OIDC discovery error. The fix depends on the version and the network. Before v2.1.227, open a direct route from the pod to every IdP endpoint. Where the pod additionally can't resolve the IdP's hostname, or the proxy won't accept `CONNECT` to an IP address, use proxy-only egress, available from v2.1.277. For the basic case on v2.1.227 or later, set `oidc.use_proxy: true`.